Twenty-nine latent bugs turned up in seconds when Claude ran one regex across a whole codebase, by the account of Twilio product director Michael Carpenter. The search came only after two root causes had been identified. One was a response body handed over as an object where a string was needed, a mistake that crashes the serverless runtime. The other was an unrelated bug sharing the same error code, which kept alerts firing after the first fix. The episode took place early in Carpenter's Claude Code project, the Feature Factory.